**Q: Am I right that the forecast-change skill in TrueGradient Planning Analysis compares forecasts from two separate experiments?**

No, it works inside a single experiment. The `truegradient-forecast-change` skill, part of the TrueGradient Planning Analysis plugin in the Claude plugin marketplace, compares two TrueGradient forecast families within one experiment and reports exactly what changed between them. The frozen baseline and the current operational forecast are two such families, and setting one against the other is an example that the plugin's listing gives. A planner who wants to know how the operational forecast now differs from the frozen baseline is asking the sort of question this skill handles.